A staking operations lead copies filter values from an internal list where everything is in capitals, and asks whether he can paste them all into a dashboard link as they are.

In TRES Finance ledger URLs the casing differs by parameter, as the tres-ledger-link skill in the TRES Finance plugin for Claude Code spells out. Two filters are lowercased: `platforms` takes names such as `ethereum` and `bitcoin`, not the uppercase enum, and `filterByBookmark` takes lowercased bookmark types. Others keep capitals: `activities` takes uppercase tag IDs such as `SPAM` or `STAKING` (or `no-label`), `assetClasses` takes enum IDs such as `CRYPTO`, `FIAT` or `NFT`, and `actions` takes financial action enum names such as `SEND` or `RECEIVE`.

For staking receipts on Ethereum, the query string mixes both cases:

```
?platforms=ethereum&activities=STAKING&actions=RECEIVE
```